Visuals meant mainly to communicate and to develop ideas, such as a landing page, an email, an animation, a social media graphic, a slide deck or a one-pager printed to PDF, sit "one click above product design," in Nate Parrott's phrase. Parrott, a product designer at Anthropic, built a tool for collaborating with Claude on this whole range of work, going beyond product mockups. It is called Claude Design.